**Seeing what a production agent did**

Once an agent runs in production, you need a record of its tool calls, the duration of every model request, its token spend, and the points where it failed. Agents built with the Claude Agent SDK can deliver that record as OpenTelemetry data in three forms: metrics, log events, and traces (which are in beta). The receiving system has to accept OTLP, the OpenTelemetry Protocol. Both self-hosted collectors and hosted observability platforms qualify when they speak it.